A marketing assistant at a fitness studio is asked to build a new free offer, copy last month's one as a starting point for another, and remove an outdated page. Before adding a plugin to Claude, she wants to know whether it covers building as well as tidying up.

Productised, a plugin in the Claude marketplace for AI-powered lead magnets (free offers that attract prospective customers), lists tools for both. Its tools for products include `create_product`, `generate_product`, `clone_product` and `delete_product`. For pages there are `create_page` and `delete_page`, and for nodes `add_node` and `delete_node`. The list also has `generate_plan`, `apply_theme` and `get_design_system`.

Going by the names, her three jobs match as follows: `create_product` or `generate_product` for the new offer, `clone_product` for the copy, and `delete_page` for the outdated page. The two tools with design-related names are `apply_theme` and `get_design_system`.